**Recovering from `Agent terminated early due to an API error`**

`Agent terminated early due to an API error: <error detail>`, shown by Claude Code v2.1.199 and later, wraps another failure that stopped a subagent. Recovery has two steps. First, read the detail after the colon, identify the underlying error, such as a usage limit or a server error, and follow the fix for that error. Second, once the underlying error has cleared, ask Claude to retry the task or resume the subagent.